The asset-comps synthesis phase, part of the `anthropics/life-sciences` repository, gives Claude a length guide for the competitive map: under about 3,500 words, with the Sources list not counted. Claude is told never to drop a competitor or a cited figure to meet it. Words are saved in three ways: paragraphs don't repeat what a table already shows, programs at competitor Levels 3 and 4 and minor standard-of-care drugs stay at one bullet or row each, and background that the reader already knows is left out.